**Wyndham Hotels and Resorts in the Claude Marketplace**

The Claude marketplace on claude.com lists a plugin named Wyndham Hotels and Resorts, which carries the tagline "Book thousands of hotels." The plugin brings hotel research into a conversation with Claude. A traveler can plan a trip, come across new destinations and compare hotels by writing in natural language. The booking itself is made outside the conversation: after exploring options within Claude, the traveler continues to Wyndham Hotels & Resorts and books directly with the company.

The listing presents the plugin as a fit for several kinds of travel and names family vacations, business stays and road trips as examples. By the listing's account, the hotels available to explore number in the thousands and are spread across more than 95 countries.

Those hotels operate under a range of brands, which the listing sorts into three tiers and illustrates with four names each. Super 8, Days Inn, Microtel and Travelodge are its examples of economy brands. La Quinta, Baymont, Ramada and Wingate stand for the midscale tier. The upscale examples are Wyndham, Wyndham Grand, Dolce and Registry Collection Hotels. According to the listing, these brands together serve every travel preference and budget.

The plugin supplies four tools, which appear in the listing under these names:

- `price_check`
- `read_guide`
- `render`
- `search`